**I assume `/review-fi-portfolio` won't run until I give it position sizes for every bond. Correct?**

No, position sizes are optional. In the LSEG Financial Analytics Plugin from Anthropic's anthropics/financial-services repository, `/review-fi-portfolio` requires only the bond identifiers, supplied as comma-separated ISINs, CUSIPs or RICs (three kinds of security identifier code). The other three inputs each have a default. When you give no position sizes or weights, the command tells Claude to assume equal weight. A specific scenario to test, such as "+100bp" for a rise of 100 basis points, can be left out, and the standard grid is the default. The valuation date is optional too and defaults to today.